Updating only the executor leaves an advisor setup half migrated. A pairing of Claude Opus 5.5 as executor with Claude Fable 5.1 or Claude Opus 5.5 as advisor is valid in the beta advisor tool, yet both of those advisors produce a 400 error once the executor becomes Claude Fable 5.2. The fix is a second edit made at the same time: change the advisor's `model` to `claude-mythos-5-2` or `claude-fable-5-2`.